**Claude Sheets: Spreadsheets Built and Edited with Claude**

Claude Sheets is a spreadsheet capability in Claude that Anthropic announced as available in beta on November 10, 2026. It belongs to the Artifacts feature of Claude.

The starting point is a prompt, meaning a request that the user writes to Claude. A person describes what they need, such as a campaign tracker or a hiring budget, and Claude can build it as a spreadsheet. The result can include tabs, formulas, formatting and drop-downs.

Once the sheet exists, Claude works on it by editing in the cells themselves. Each change that Claude makes is outlined, which lets the user follow what it did. A person who asks Claude to revise a hiring budget, for example, can look at the outlined changes to see where Claude edited.

A sheet is also not limited to the person who first asked for it. The user can share it, and their team can then work on it with them and with Claude. Three parties can therefore edit one spreadsheet together: the user, the user's teammates and Claude.

In sequence, the beta covers three activities. Claude builds the spreadsheet from a prompt, Claude edits it in the cells with its changes outlined, and the shared sheet becomes something that the team and Claude edit jointly.